**Instructions, deep links and data import in Claude Desktop on 3P**

An administrator of Claude Desktop on 3P (third-party deployments) who wants the app to stop handling claude:// deep links looks for "Disable claude:// deep-link handling", the key `disableDeepLinkRegistration`. Importing data from Claude.ai is covered by "Claude.ai data import", which is `claudeAiImport`. Instructions from the organization belong to "Organization instructions", or `organizationInstructions`. Each of these managed-configuration keys is listed under Capabilities and carries the badge showing that it also works with the Admin Console.